**Q: I only want Claude to remember one particular thing about my role. Do I need to redo a whole memory import for that?**

A new import isn't necessary. In Claude's new memory experience, you can add specific information to memory in two ways. The first is through Settings: go to Settings > Your Claude, select "Open" next to Claude's memory, and enter the information in the "Tell Claude what to change" box. In the older Settings layout, go to Settings > Memory instead. The second is to ask Claude in chat. Both routes are also useful after an import, since Claude may not retain imported personal details unrelated to work.